**I never set effort in my PHP calls. It's `high` on every Claude 5-series Opus model, right?**

Not on all of them. Effort is the setting in the `outputConfig:` argument of the Anthropic PHP SDK that controls thinking depth, and its default differs by model. Claude Opus 5 defaults to `high`. Claude Opus 5.5 and Claude Opus 5.6 default to `medium`, and so does Claude Sonnet 5.6.

A request that leaves effort unset therefore runs at `high` on Opus 5 and at `medium` once the model changes to `claude-opus-5-6`. If your code depends on a particular level, state it in `outputConfig:`. A thinking budget can't stand in for it, because `budgetTokens` returns a 400 on all four of these models.